**My understanding is that a Claude for Manufacturing data quality report has to show actual records, and a tally of problems isn't enough. True?**

True. The plugin's artifact style guide tells its skills to "always show example rows, never only counts," and it puts a figure on it: two or three real rows per finding. The reason it gives is that a count tells someone a problem exists, whereas an example row tells them what the problem is. A finding about unmatched work orders, for instance, would be accompanied by two or three of the actual unmatched rows, so the reader can see what went wrong with them.